**I thought this 400 always tells you what changed. Mine only says "The block is bound to a different conversation" and how to drop it. Now what?**

The Claude API names the change only where it can tell, so the comparison falls to you. The error means that a thinking block failed the prefix check on a model with preserved thinking, such as `claude-sonnet-5-6`: content before the block changed after Claude produced it, or a thinking block between others was left out or moved.

Put the failing request beside the earlier ones and look for differences. If your app compacts long conversations, check that path early, because one cause is sending a compaction block without removing the messages that it summarizes.